**Once the rounds are over, do I get any kind of recap from the Debate Practice Simulator?**

Yes, through the Analysis Phase, the last of three phases in the Debate Practice Simulator that Claude builds as a React artifact (interactive tool) in Claude Academy's debate practice example. It shows a performance breakdown with color-coded statistics across all three rounds. A round-by-round history lays out each challenge, your response to it and the evaluation you received. The opposition research brief is there as well, displaying Claude's analysis of the strongest counterarguments to your position.